**Allowing members to bring their own connectors to Claude Desktop**

An admin in Claude for Government who wants members to add connectors themselves in Claude Desktop has to turn on a setting, because it starts in the off position. The choice can be made for the tenant, for an organization, or for a group. The control is under Config > Integrations, is called **Let members add their own connectors**, and first shipped in release 2026.09.22.1.